**Q: I'm new to claude-for-legal, and our playbook is still patchy. What happens if vendor-ai-review reaches a contract term we never took a position on?**

The vendor-ai-review skill in the ai-governance-legal plugin tells Claude to ask you. The playbook is your team's set of recorded negotiating positions, and when it has none for a term on the skill's list, the scripted question is:

> "Your playbook doesn't cover [term]. What's your default position, your acceptable fallback, and your automatic no? I'll add it to `~/.claude/plugins/config/claude-for-legal/ai-governance-legal/CLAUDE.md` so the next review is consistent."

You therefore give three answers for the missing term, and they are written into the plugin's CLAUDE.md file. Later vendor reviews can then be measured against the same position.